**What problems is resumption actually built for?**

*Writing a design note on Claude API betas. I need the use cases for Resumable Messages in a sentence or two each.*

There are three. The first is volume: a turn has to produce more output than one request allows. The second is duration: the turn needs more time than one request allows. The third is broken endings, where long responses stop partway through a sentence or partway through a tool call. In each case this beta feature lets one assistant turn pause and finish in a later request by means of a resumption token. Add one caveat to your note: Resumable Messages target long responses, and a short response might not receive a token.